**Memory files as a store for cleared results**

Memory files, which Claude writes through the Claude API's memory tool, hold details that would vanish when context editing (beta) clears old tool results. Claude saves what matters, then looks it up after the clearing. The pairing suits long workflows that would exceed the context window yet still depend on earlier results, such as editing many files while keeping a summary of finished changes. The API's save-now warning isn't sent on Claude Opus 5.6 or Claude Sonnet 5.6, so test that saves happen in time there.